**Q: Our codebase is huge, but it's a normal Git repo maintained by engineers. Is that the kind of setup Claude Code is built for?**

Yes, provided the code also follows standard directory structures. According to Anthropic's May 2026 article on large codebases, Claude Code is designed around conventional software engineering environments with three traits: engineers are the primary contributors to the codebase, the repository uses Git, and the code is organized in standard directory structures. Size does not rule a project out of that category, and Anthropic says most large codebases fit the mold. Setups that depart from it, such as those with unconventional version control, require additional configuration work.